The `xhigh` value of `output_config.effort`, the Messages API control for how many tokens Claude spends, is where Claude Opus 4.7 should start for coding and agentic work. The same recommendation covers exploratory tasks: repeated tool calling, detailed web search and knowledge-base search. Token usage is meaningfully higher than at `high`. This Python request sets it:

```python
import anthropic

client = anthropic.Anthropic()

response = client.messages.create(
    model="claude-opus-4-7",
    max_tokens=4096,
    messages=[{"role": "user", "content": "Write a Python function that merges overlapping intervals"}],
    output_config={"effort": "xhigh"},
)
```

At `xhigh`, longer agentic runs need a much larger `max_tokens` than this short example uses.